**Q: My chat app rewrites earlier turns before resending the conversation to Claude. Now I see a 400 about an invalid signature "bound to a different conversation". What does that mean, and which models do this?**

The Claude API returns `Invalid signature in thinking block ... bound to a different conversation` when you replay a history that was edited and still contains thinking blocks, the blocks holding the model's earlier reasoning. Your rewriting step is the trigger. On Claude Fable 5.2, Claude Mythos 5.2, Claude Opus 5.6 and Claude Sonnet 5.6, this check applies on every account. On Claude Fable 5.1, Claude Mythos 5.1, Claude Opus 5.5, Claude Sonnet 5.5 and Claude Haiku 5.5, it applies with preserved thinking.